A real estate agent has two jobs waiting: a new property description to write and a stiff email to a buyer that needs reworking. She has already given Idiolect, a voice-matching plugin in the Claude marketplace, a few pieces of her own writing. Her question is whether it helps only with fresh text or also with text that already exists.

The Idiolect listing covers both cases. It says that after a voice has been captured, every draft or rewrite that the connector returns comes back sounding like the user. The condition matters: the capture comes first, because that step builds the profile of how she writes. The plugin's tools include `draft_in_voice` and `rewrite_in_voice`. The listing places full ghostwriting in the Pro tier, while capturing a voice is free.